**Worked Example: Winning a Client with the Bonsai Plugin for Claude**

Consider a freelance web designer who has connected Bonsai, a client-management and business tool, to Claude. Bonsai's marketplace listing says such a user can run client work by asking, starting with the first lead and ending with the final invoice, and it promises "less admin, more time for paid work." This example follows the stage before the work is won.

**Recording the person.** After meeting a prospect, the designer types: "Add Alex Rivera at Acme as a contact." The request falls under the plugin's CRM (customer relationship management) feature, which handles adding contacts and companies and keeping notes. The same feature lets the designer see a client's emails, meetings, documents and invoices.

**Recording the opportunity.** Next comes: "Add a $12,000 deal for Acme." The deals feature tracks leads, sets deal values and moves deals through the designer's pipeline stages, the steps a prospective job passes through. According to Bonsai, this shows what work is coming and which leads need a follow-up.

**Preparing the offer.** The designer then asks: "Draft a web design proposal for Acme." Claude drafts from the designer's own templates and includes pricing and taxes. Contracts and quotes can be drafted the same way.

**Sending it.** The last step belongs to the designer, who reviews the draft and sends it from Bonsai. Bonsai's claim for this feature is "a client-ready document in minutes."